View-only access or a public link blocks a recipient from exporting a Claude 3D Builds design directly, but it may not keep them from getting a file. A recipient who also has 3D Builds, which is in beta for Pro, Max, and Ultra plans, may be able to duplicate the design and edit or export that copy. Sharing itself works as for every artifact, through the "Share" button.